**Newer models get every feature, so the highest-numbered Opus must be my safest pick for threshold compaction on Azure-hosted Foundry. Correct?**

Not on that variant. Microsoft Foundry (hosted on Azure) lists three Opus models for threshold compaction: Claude Opus 5.5, Claude Opus 5 and Claude Opus 4.8. Claude Opus 5.6 is absent, and so are Claude Opus 4.7 and Claude Opus 4.6, which means the gaps sit at both ends of the version range.

Microsoft Foundry (hosted on Anthropic) lists all six: Claude Opus 5.6, 5.5, 5, 4.8, 4.7 and 4.6. On either variant, threshold compaction is a beta Messages API feature that summarizes older context automatically after input tokens reach the configured trigger.